**Claude Desktop on a network with no route to the internet**

A research station's computers sit on an isolated network with no connection to the internet, and Tomás has been asked to roll out Claude Desktop there as a third-party (3P) deployment. He wonders whether he can keep the default update behavior, in which the macOS and Windows apps download updates from Anthropic's update server automatically.

He can't. An isolated network like this is an air-gapped environment, and disabling auto-update is required for air-gapped environments. Tomás sets `disableAutoUpdates` to `true` in the deployment's configuration. From then on, the organization's IT team distributes each new version itself, for example through its MDM (device management) system on its own schedule. The same responsibility applies to any 3P deployment that disables auto-update, air-gapped or not, so Tomás adds Claude Desktop to the list of software that his team delivers.